**Worked example: one Python script from Google Cloud KMS key to attached workspace**

Suppose a team already holds a key in Google Cloud KMS and wants Claude Platform to use it as a customer-managed encryption key (CMEK). The Admin API does this in three calls, made in order: create an external key, validate it, then attach it to a workspace. The sequence is for Claude Platform only. Claude Enterprise, Claude Platform on AWS, and Claude Models on Google Cloud (Anthropic managed) each follow their own setup steps.

```python
import anthropic

client = anthropic.Anthropic()

external_key = client.organization.external_keys.create(
    display_name="<friendly-name>",
    geo="us",
    provider_config={
        "type": "gcp",
        "key_name": "projects/<your-project-id>/locations/<region>/keyRings/<your-keyring-name>/cryptoKeys/<your-key-name>",
    },
)

validation = client.organization.external_keys.validate(external_key.id)
if validation.status != "success":
    raise SystemExit(f"error: {validation.error}")

workspace = client.organization.workspaces.update(
    "<workspace-id>", external_key_id=external_key.id
)
print(f"external_key_id: {workspace.external_key_id}")
```

In the first call, `key_name` holds the full key resource name, beginning with `projects/`. The response has `"type": "external_key"`, the `display_name`, and an `id` shaped like `ekey_<id>`. Both later calls need that ID, so the script passes `external_key.id` along.

A passing validation returns `{"type": "external_key_validation", "status": "success", "error": null}`. When `status` comes back as `failure`, the reason is in `error`, and this script prints it and stops.

The stop is there because the third call is permanent: an attached key can't be detached, and Anthropic can't recover the protected data if the key is deleted. The workspace ID starts with `wrkspc_`, and the printed `external_key_id` shows which key is now attached.